**Where's the field for the streaming endpoint? I only see one gateway URL in the self-hosted Claude Managed Agents settings.**

The server works the streaming address out from `inference.gateway.url` once `inference.gateway.streaming` is on. How it does so depends on `inference.gateway.format`:

- `bedrock-invoke`: the configured URL gets `-with-response-stream` added to its end.
- `vertex-raw-predict`: `:rawPredict` is replaced by `:streamRawPredict`.

For example, a configured `https://gateway.example.com/models/{model}:rawPredict` turns into `https://gateway.example.com/models/{model}:streamRawPredict` for the streamed call. Keep `:rawPredict` in the setting and don't write the streaming suffix yourself, since the Vertex format requires the URL to end in `/{model}:rawPredict`. Streaming is off by default for both of these formats, and these settings apply only with `inference.provider: gateway`.